Halfway through a refactoring session, a backend engineer named Tomasz sees that Claude saved a note for itself and got an error back about rewriting an index. He worries that the note was lost.

It wasn't. Claude Code's auto memory, where Claude keeps its own notes across sessions, has an index file named `MEMORY.md`, and only its first 200 lines or 25KB load at session start. After Claude writes to that file, Claude Code measures it against both read limits. When the file is over either one, the write still goes through, but Claude Code returns an error that tells Claude to rewrite the index. The message is addressed to Claude, whose way of keeping `MEMORY.md` concise is to move detailed notes into separate topic files.